**An unset variable leaves the version blank**

After moving a hotel chain's reporting service to a new deployment environment, a developer sees every Claude Compliance API call fail with status 400. The service fills its `anthropic-version` header from an environment variable that nobody copied over, so the header goes out empty.

Every Compliance API endpoint returns a 400 `invalid_request_error` when that header is empty or holds something other than an available API version. The message repeats the value that was sent, which shows what the service really transmitted. A request carrying `2026-10`, for example, gets:

```text
anthropic-version: "2026-10" is not a valid version
```

Switching to another endpoint changes nothing, since all of them apply this check. The developer restores the variable with an available API version, confirms that every request sends it, and then resends.